PDF Token Saver is a plugin listed in the Claude marketplace on claude.com. Using it involves two steps: the user pastes a link to a PDF and then asks a question about the document. Claude reads the text of that PDF to answer. The plugin's listing states that reading the text this way takes about half the tokens of an attached PDF on average, so the figure describes a typical saving and is not a guarantee for every file.